The time from first alert to containment, taken from a team's most recent real incident or live exercise, is the metric Anthropic's Michael Moore suggests for an incident response project. For a post-quantum cryptography (PQC) project, he suggests counting what share of the organization's systems a cryptographic inventory covers. These two measures close the list of seven metrics in "Seven security projects for defenders to start now," published December 18, 2026.